`inventory/` is the prefix where Amazon S3 delivers daily S3 Inventory reports for `slab/` and `media/` in an EFS customer-owned storage bucket (Enterprise Frontier Safeguards, in beta). Delivery stays inside the same bucket. The setup file also configures two further reports, which cover those same prefixes beneath `safeguards-data/` and are written to `safeguards-data/inventory/`.